The Claude Tag Get Bundle endpoint, in the Claude API's beta organization API, can be called with curl. The command below reads the Bundle's identifier from `$BUNDLE_ID` and sends the API key as a Bearer token in the `Authorization` header. It returns one Bundle, a named set of access that Claude can use in Slack.

```bash
curl https://api.anthropic.com/v1/organizations/claude_tag/bundles/$BUNDLE_ID \
    -H 'anthropic-version: 2026-10-21' \
    -H 'anthropic-beta: experimental-claude-tag-2026-10-21' \
    -H "Authorization: Bearer $ANTHROPIC_API_KEY"
```